# How to give Claude Code new tools and reach MCP data

**Step 1: Choose between a tool and a workflow.** If Claude needs a custom tool, connect an MCP (Model Context Protocol) server. If you want a reusable prompt-based workflow, write a skill. A skill adds no new tool entry, because it runs through the existing `Skill` tool.

**Step 2: See which resources the server exposes.** After a server is connected, the built-in `ListMcpResourcesTool` lists the resources of connected MCP servers. The list leaves out MCP Apps UI resources, which are pages meant for a host application to render, so such a page missing from the list is expected.

**Step 3: Read the resource you need.** `ReadMcpResourceTool` reads one specific MCP resource, identified by its URI.

**Step 4: Subscribe to events.** `McpEvents` lists the events that connected MCP servers offer and subscribes to one of them. Reading is a separate job that belongs to `ReadNotifications`. That tool reads MCP events, and it also reads the notifications queued for a cloud session or a Remote Control session.

**Step 5: Check claude.ai connectors if you work in the cloud.** `ListConnectors` lists the claude.ai connectors that are installed. It exists in cloud sessions only, so asking for that list from a local session won't involve this tool.

The five built-in tools split into three groups: `ListMcpResourcesTool` and `ReadMcpResourceTool` handle resources, `McpEvents` and `ReadNotifications` handle events, and `ListConnectors` covers claude.ai connectors.